Rillet's AI agents can generate what its Claude Marketplace listing calls board-ready reporting. The listing describes three tasks for the agents in this agentic ERP: producing financial statements, investigating variances, and explaining what changed and why. It adds that every number is traceable to the ledger.